A Markdown summary can be rescued from a Claude Managed Agents (beta) session even when listing by `scope_id` fails, but a PNG chart cannot, since the workaround carries text files only. It applies when an older SDK or an endpoint error blocks the session filter on `files.list`. The contents cost output tokens, which is one reason to treat it as a temporary measure and not the main route. The workaround is a follow-up `user.message` telling the agent to `read` every file in `/mnt/session/outputs/` and return what it finds, which arrives as `agent.message` text.